**We already run Vault at vault.internal. What's the minimum config to point the agent server at it?**

A self-hosted Claude Managed Agents server needs four things in the `secret_store` section of its settings file: `type: hashicorp_vault`, the Vault `address`, a `prefix` reserved for the server, and one login method.

```yaml
secret_store:
  type: hashicorp_vault
  address: https://vault.internal:8200
  prefix: cma-server/prod/
  token_file: /run/vault/token
```

The login method can be `approle`, `kubernetes` or `token_file`, and you must set exactly one of the three. This example uses `token_file`, which needs Vault Agent running beside the server to write the token. Pointing `address` at a different Vault later means the server no longer finds the vault credential secrets it wrote before, until you switch back.